Three kinds of professionals should be consulted before clinical study planning moves forward: clinical trial experts, biostatisticians and regulatory affairs specialists. The reason given is that a trial protocol is a complex, high-stakes document that calls for expertise from several disciplines. This position is taken by the clinical-trial-protocol skill, a protocol generator for devices and drugs in the anthropics/healthcare repository on GitHub, which calls such professional consultation essential.